The chat agent for a ticketing site runs on several replicas that already share a Redis instance. Jonas, the backend developer, wants any replica to continue any conversation and is unsure how to lay out the data.

The Claude Agent SDK's key-value-store reference adapter gives him a model, with Redis as its example. It implements `SessionStore`, the interface through which the SDK mirrors session transcripts to an external backend. The adapter keeps one list per transcript: `append()` pushes entries onto that list, and `load()` reads them back in range. Alongside the lists it maintains a sorted index of sessions.

Jonas finds the TypeScript code at `examples/session-stores/redis` in `anthropics/claude-agent-sdk-typescript`, and the Python code in `redis_session_store.py` under `examples/session_stores/` in `anthropics/claude-agent-sdk-python`. He copies it in, since it is not a published package, and hands it his configured client. A replica resumes from a working directory matching the original run's.